Hannah works in IT at a logistics company and looks after an automation that manages groups and custom roles for staff through Anthropic's Admin API. While tidying it, she finds a line that adds a special header to each request and wants to know whether it is still required.

The header is `ce-user-management`, and those calls can go without it. According to Anthropic's changelog, Enterprise user management is now out of beta and is a stable API, and as part of that change the Admin API's group and custom role endpoints no longer need the `ce-user-management` header.

Her cleanup is therefore small: she removes the line that sets `ce-user-management` on the group and custom role requests. The changelog names those two kinds of endpoint specifically, so they are the ones she edits.